A guest asks the smart speaker in her hotel room whether the spa has a free slot this evening. The assistant, built on the Claude API, calls an availability tool, and the room goes quiet long enough that she repeats the question.

With no screen, the gap has to be filled with sound, and the application can do that itself. When a tool call starts, it speaks a short holding phrase such as "Let me check the spa schedule." This is the voice counterpart of a status line naming the current tool: it fills the gap from the application's side, whereas the `display` field on the thinking configuration decides what the API streams while the model thinks. The phrase changes how long the wait feels more than how long it lasts, so the developer keeps tracking time to finish and runs the quality eval.